**Q: My understanding is that the comps-analysis skill doesn't call for a median or quartiles on Market Cap or Revenue. Is that so?**

That's right. The comps-analysis skill in Anthropic's anthropics/financial-services repository treats both as size metrics, which don't need statistics rows (maximum, quartiles, median, minimum). Revenue, EBITDA and Net Income are left out because absolute size varies by company scale. Market Cap and Enterprise Value (EV) are left out because they aren't comparable across different-sized companies.

The columns that do need statistics are the comparable metrics: Revenue Growth %, Gross Margin %, EBITDA Margin %, EPS, EV/Revenue, EV/EBITDA, P/E, Dividend Yield % and Beta. EBITDA itself therefore needs no median, while EBITDA Margin % and EV/EBITDA do.